Resume Generator is one of the Claude Agent SDK demos in Anthropic's `anthropics/claude-agent-sdk-demos` repository. It web-searches a person's name, drawing on LinkedIn, GitHub and news, and assembles the findings into a resume. The output is a one-page `.docx` file. The demo is intended for local development only and should not be deployed to production or used at scale.